`org_limit` appears on each limiter in the default, overrides-only response of the Claude Rate Limits API workspace endpoint, next to `type`, `value` and `source`. It holds the organization-level value for the same limiter. It is `null` when the organization has no configured limit for that limiter type. In this mode `source`, which says where `value` comes from, is `{"type": "workspace"}`.

```json
{
  "type": "requests_per_minute",
  "value": 1000,
  "org_limit": 4000,
  "source": { "type": "workspace" }
}
```